**Switching model or permissions during a session**

A Python Agent SDK session running in `auto` permission mode drops to `default` mode when it moves to a model that lacks auto mode support, so a model switch can affect permissions too. On `ClaudeSDKClient`, that switch is made with `set_model()`, where `None` brings back Claude Code's default model. To alter the current session's permission mode directly, use `set_permission_mode()`.

```python
import asyncio
from claude_agent_sdk import ClaudeSDKClient


async def main():
    async with ClaudeSDKClient() as client:
        await client.set_permission_mode("acceptEdits")
        await client.set_model(None)  # Claude Code's default model


asyncio.run(main())
```